**Q: When a background agent in Claude Code notifies me, can I tell whether it's waiting on something or was cut off?**

The notifications became more informative in Claude Code 2.1.299, dated October 14, 2026. That release improved background agent notifications to call out three situations:

- The agent is only waiting on its own background work.
- A message reached the agent too late to be reflected in its result.
- A usage limit stopped the agent.

The second one matters if you sent a follow-up instruction, because the notification tells you the result didn't take it in. The third lets you distinguish an agent halted by a usage limit from one that is merely waiting.